**Financial research tools among Claude plugins**

Someone browsing claude.com's Claude plugin marketplace for financial research tools will find an entry that offers them together with analytics and intelligence tools. The marketplace page states that this set of tools runs on Bigdata MCP. The entry is named Bigdata.com, and its description calls it the official plugin from Bigdata.com.